`--marketplace <source>` is a `claude plugin install` flag that installs a Claude Code plugin from the marketplace at `<source>`. The plugin is given by its bare name, without the `@marketplace` suffix. If you haven't added that marketplace yet, the command adds it first. The flag requires Claude Code v2.1.292 or later.

```bash
claude plugin install formatter --marketplace <source>
```